**New to Claude Managed Agents here. My session is sitting idle after a `session.error` about a web tool setting that used to be valid. Do I have to throw the session away?**

You can keep it. Claude Managed Agents (beta) lets you recover a session whose `web_search` or `web_fetch` setting was accepted earlier and then found invalid when the tool was first initialized. Recovery takes three steps:

1. Update the session's tools with a corrected setting.
2. Apply the same correction to the agent, so that sessions created later begin with a working configuration.
3. Send a fresh `user.message` to the session.

The last step matters because the session returned to `idle` without retrying, and the new message is what continues it.